Traffic separation for zero data retention (ZDR) keeps eligible and ineligible customers ("end customers") apart, using a different container on each Claude platform. The Claude API, Claude Platform on AWS, and Claude Models on Google Cloud (Anthropic managed) use a workspace per group. Amazon Bedrock uses an AWS account per group. Claude Models on Google Cloud (Google managed) uses a Google Cloud project per group. Microsoft Foundry uses an Azure subscription per group, with eligible end customers in one that has Legacy ZDR. For those last three, send your Anthropic account team the account IDs, subscription IDs, or project numbers, saying which group each project serves.